**What is `topaz-video-upscale` in QuickDesign?**

It is the slug for a Topaz video upscaling model described in the QuickDesign skill, part of the `claude-plugins-community` GitHub repository. The skill's entry lists it under category `video_upscale`, with fal as the provider and the status `post-pipeline`, which matches its job of running after a video has been generated and its segments joined. The model takes 720p or 1080p generation output and raises it to 1080p or 4K. QuickDesign bills it per second of video, and an optional 60fps setting multiplies the price.